**Giving Claude access to a second folder**

An agent built with the TypeScript Agent SDK works in one current directory, which is `process.cwd()` unless the `cwd` option says otherwise. Work that spans another folder, such as a shared library, needs that folder added. Each added path reaches Claude Code as an `--add-dir` argument, and this brings more than file access: with the `project` setting source, the folder's skills, commands and subagents get loaded too. The paths belong in `additionalDirectories`, a string array that starts out empty.